**Giving a colleague admin access right away**

An owner in Claude for Government who wants a colleague to start managing users, seats and settings does not have to wait for the promotion to take hold. Once the colleague is made an Owner, a refresh is all they need before the admin portal opens for them, because role changes apply at once. The change is made on the **Users** page by picking the new role from the **Role** dropdown on that person's card.